If a machine's cloud role can open the storage bucket, code running in an agent session on that machine could take the role and get to all the files. That exposure exists when self-hosted Claude Managed Agents runs on Docker Compose with a bucket as the store for the Files API, which is in preview. To avoid it, the operator doesn't use the host's cloud role for bucket access. The server is passed a separate credential meant for the bucket instead.